Up to what point can a developer expect Claude Sonnet 5.5 to know the most and be most dependable about it? The answer is June 2026, the same month at which the model's training data is cut off. The specification that captures this date, marking how far a Claude model's knowledge is most extensive and reliable, is called the reliable knowledge cutoff.